`platform_user_profile_google_managed_data_controls_updated` is an activity type listed by the Compliance API at `GET /v1/compliance/activities`. It signals an update to the Google-managed data controls of a user profile. The activity identifies the profile through `user_profile_id`, a string holding the profile's tagged ID, and it may also have `updates`, an optional array of objects.